**Test plan: verifying Claude geo controls in a scratch workspace**

*Purpose.* The legacy US-only opt-out on Claude Platform was a single organization-level setting covering all requests. The current controls have two parts: the `inference_geo` parameter, which picks `"us"` or `"global"` per API call, and the Console settings `allowed_inference_geos` and `default_inference_geo`, which enforce a policy across every key in a workspace. This plan exercises both on the first-party Claude API.

*Setup.* At `platform.claude.com/settings/workspaces`, click **Create workspace**. On the page that opens (`platform.claude.com/settings/workspaces/new`), enter a name, confirm the **Workspace geo** value and click **Create workspace**. Claude Models on Google Cloud (Anthropic managed) doesn't show that field. Then allow only `"us"` and make it the default, imitating a migrated workspace.

*Probe (Python SDK).*

```python
client = anthropic.Anthropic()

response = client.messages.create(
    model="claude-opus-5-6",
    max_tokens=1024,
    inference_geo="global",
    messages=[{"role": "user", "content": "Say hello."}],
)
print(f"Inference geo: {response.usage.inference_geo}")
```

*Cases.*

1. Run the probe as written. Expect a 400 error, because `"global"` is not an allowed geo.
2. Change the value to `"us"`. Expect success, with `us` printed.
3. Keep `inference_geo` and substitute a model older than Claude 4.6. Expect a 400 error, since those models don't support the parameter. Their requests are billed at standard pricing.
4. Rehearse the switch to global routing: add `"global"` to the allowed geos and set `default_inference_geo` to `"global"`. Run the original probe again and expect success.

*Exit criterion.* Case 4 is the procedure for a migrated workspace whose data residency requirements have changed and whose owners want better performance and availability. Apply it to production only when that condition holds.